# Briefing: size limits and thresholds in the Notion API

The `notion-api` skill in Anthropic's `claude-tag-plugins` repository records several numeric limits for Notion API version 2025-09-03. They cluster around four values: 100, 25, 2000 and 1000.

**The number 100** appears in four places.

- `POST /pages`, which creates a row under a `data_source_id` parent or a sub-page under a `page_id` parent, accepts at most 100 blocks in the `children` field of its body, `{parent, properties, children?, icon?, cover?}`.
- `PATCH /blocks/{id}/children` appends blocks to the end, 100 at most, with `{children: [...], after?: "BLOCK_ID"}`.
- `GET /blocks/{id}/children` allows a `page_size` up to 100, alongside `start_cursor`. It lists direct children only, so deeper content is reached by recursing on blocks marked `has_children: true`.
- A `rich_text` array, the list of rich-text objects that makes up most Notion text, is capped at 100 items.

**The number 25** marks where a property value counts as large and must be read through the paginated `GET /pages/{id}/properties/{property_id}`, which retrieves one property's value. That applies to `rich_text` or `title` beyond 25 items, `relation` beyond 25 references and `people` beyond 25. Full `rollup` results need the same endpoint.

**The character limits** apply inside individual rich-text objects. A `text.content` string and a `text.link.url` may each run to 2000 characters, and an `equation.expression` to 1000.

Updates to a page need not resend every property. `PATCH /pages/{id}` takes `{properties?, archived?, icon?, cover?}` and leaves unchanged whatever properties the body does not include.